**My self-hosted Agent Proxy isn't hosted on Google Cloud, but it has to read Google Cloud Secret Manager. How do I give it credentials? If it boots cleanly, am I done?**

Use a credential file. Set the `GOOGLE_APPLICATION_CREDENTIALS` environment variable for the proxy to the path of that file, and Claude Code's self-hosted Agent Proxy takes its Google Cloud identity from it. A machine outside Google Cloud is a typical case for this. The identity should be a service account and not a person's sign-in.

A clean start proves nothing about the file, because the proxy comes up even when the credential file is bad. Send a test request afterward to confirm that the identity works.